**Q: A tutorial says to type `/vim` in Claude Code for vim keybindings. Doesn't work. `/tag` neither. Broken install?**

Your install is probably fine, and the tutorial is out of date. Claude Code 2.1.92 (April 4, 2026) removed both the `/vim` command and the `/tag` command.

Vim mode itself was kept, and only the way to switch it changed. From that release, you toggle it by running `/config` and changing the Editor mode option.

The same version also changed `/release-notes`, turning it into an interactive version picker in which you choose a version. To see which Claude Code version you have, run `claude --version` in your terminal.